**What actually carries over between models when you pair them up? I figured the strong Claude model's skill would rub off on the weaker one.**

Skill is the part that doesn't carry over. In multi-model setups, verification transfers from one model to another, and capability does not. Pairing models therefore won't lend one model the other's ability, but checking work can cross between them. Checking needs something to look at, which is why a task with a visible, checkable artifact is among the few shapes where a team may be worth testing in an eval-driven cost-reduction search for a Claude-powered app. It earns a task-shape preflight only. The team still has to beat the cost and score that one strong model reaches at the right effort.